Sofia, a product designer, has been handed an address by her engineer: `https://random-name.trycloudflare.com/mcp`. She is supposed to try the team's new interactive widget in Claude but cannot tell where the address goes.

The widget is an MCP App, an interactive UI served by a Model Context Protocol server, and Claude reaches that server through a custom connector. Claude on the web and Claude Desktop both support MCP Apps. To add the connector, Sofia clicks her profile, goes to **Settings**, opens **Connectors**, and finally chooses **Add custom connector**, where she supplies the server's public URL. The URL needs to end in `/mcp`; a freshly generated tunnel address lacks that suffix until someone appends it. Custom connectors are available on all Claude plans, although the Free plan allows only one.